When model calls from several self-hosted Claude Managed Agents deployments arrive at a model gateway, a header with a distinct value per deployment is what tells them apart; `x-tenant-id` is one possible name. Separation has to extend to stored secrets as well, so deployments that use a secret manager keep their secrets apart there. The place to define the per-deployment header value is `inference.headers`.